**Security review: why a Claude API federation rule pins both `sub` and `email` for Google tokens**

With Workload Identity Federation (WIF), the federation rule's `match` block determines which Google identity tokens can be exchanged for a Claude API access token. The reviewer's questions about this block follow.

```json
"match": {
  "audience": "https://api.anthropic.com",
  "claims": {
    "sub": "104892101234567890123",
    "email": "inference-worker@my-project.iam.gserviceaccount.com"
  }
}
```

**What are the two parts?** `audience` is the value that the workload requests its token for. `claims` lists the token claims that must match.

**Why two claims for one account?** They do different jobs. People can read `email` and recognize the Google service account. `sub` is the account's numeric unique ID, and Google does not reuse it.

**What does `sub` guard against?** An address can come back. Suppose `inference-worker@my-project.iam.gserviceaccount.com` is deleted and someone later creates a new service account with that same email. Tokens for the new account carry the familiar address but not the old ID, so a rule that pins `sub` does not match them.

**Where does the number come from?** Run the following with the workload's own service account email in place of the sample:

```bash
gcloud iam service-accounts describe inference-worker@my-project.iam.gserviceaccount.com --format='value(uniqueId)'
```

**How is the rule checked against a real token?** Decode an identity token from inside the workload before attempting the exchange. Its `iss` should be `https://accounts.google.com`, its `aud` should be `https://api.anthropic.com`, and its `email` should equal the address in the rule.